**A daily export should be fine for keeping up with jobs as they come in through the afternoon, shouldn't it?**

It won't be. The build-connector skill in Anthropic's Small Business plugin names latency as the main weakness of a scheduled export, the path where a system emails or drops a file on a timetable. A daily export cannot support anything that needs same-hour data, so tracking jobs as they arrive is outside what it can do. The path suits once-daily needs. The skill also tells Claude to state this limit to the owner directly instead of letting them discover it after the export is running.